Consider a company whose parent organization links one Claude Enterprise organization and one Claude Console organization. On the Enterprise side, its code needs to manage members and groups. On the Console side, its code needs to manage members, workspaces and Developer API keys. The two lists overlap only in members, yet both jobs belong to the Admin API, which covers a different set of objects in each kind of organization.